**Memo to finance: why a busy customer can cost us nothing**

You asked why some customers show heavy Claude usage in our monthly report beside a cost of zero. The reason is Linked billing, part of Claude Platform OAuth (a Beta Service), which lets our app bill requests to a customer's own Claude organization.

**How the report is built.** We query the Usage and Cost Analytics API. Each customer has a user profile in our organization, and we get one row per profile by grouping on `user_profile_id` and nothing else, with `time_bucket_width` omitted. This works on both the usage endpoint and the cost endpoint. Customers with no usage during the month have no row at all.

**What the usage includes.** The API counts requests we pay for and requests the customer pays for. The Claude Console's User profiles page counts the same way.

**What the two cost fields mean.**

- `amount` is our cost when we pay, and matches the measure that the Console labels **Your spend**. When the customer pays, it is 0.
- `list_amount` is the list price, whoever pays.

A customer who pays for all of their requests therefore shows usage and a list price, with zero in `amount`.

**What we can't provide.** You also asked for a "paid by" column. The API has no field that records the payer and no filter on it. We can flag rows with `amount` at 0 and `list_amount` greater than 0, a pattern that usually means the customer covered the whole row. We will label that flag "likely customer-paid".